# Code review: fetching Claude files through Microsoft Foundry

**The change:** a shell script runs the following command for every file ID in a list and reports any HTTP 400 response as "bad request".

```bash
curl https://$ANTHROPIC_FOUNDRY_RESOURCE.services.ai.azure.com/anthropic/v1/files/$FILE_ID/content \
    -H 'anthropic-version: 2026-10-21' \
    -H "api-key: $ANTHROPIC_FOUNDRY_API_KEY"
```

**Comment 1: the request is right.** On Microsoft Foundry, the Download File call authenticates with the `api-key` header, set here from `ANTHROPIC_FOUNDRY_API_KEY`. The resource-based host and the `/anthropic` prefix before `/v1/files/` are also correct.

**Comment 2: the list may include files that cannot be fetched.** `GET /v1/files/{file_id}/content` returns a file's content, but only when a tool such as the code execution tool generated that file. Please limit the list to tool-generated files.

**Comment 3: handle `file_not_downloadable` by name.** When a file has `downloadable: false`, the endpoint responds with HTTP status 400 and the code `file_not_downloadable`. Logging "bad request" hides the actual reason, which is that the file is not one the endpoint allows to be downloaded.

**Comment 4: read the code from the body.** Download File puts its specific error codes in `error.details.error_code` of the response body, so the script should log that value next to the status. It also needs a fallback branch, because this method, like any other in the Claude API, can return the general HTTP errors too.